**Q: Will adopting Claude Ship mean tearing out our branch protection setup? And what do admins get to configure?**

Your setup can stay. Claude Ship, Anthropic's product for reviewing, fixing, and approving pull requests, works with the branch protection and required checks a team already has. On configuration, admins tailor each repository separately. They pick the review level from three options, Quick, Standard, or Deep. They decide when reviews run. They also configure spend limits. Anthropic notes that a team can begin with a single repository, choose a review level and review timing for it, and set a monthly spend limit.